Technology stack modernization, in Anthropic's Code Modernization Playbook, means replacing outdated languages and frameworks with modern alternatives that support current development practices and attract top talent. The playbook credits modern runtime environments with performance improvements from garbage collection, just-in-time compilation and hardware optimization. On security, it says vulnerabilities decrease significantly with actively maintained technologies, which receive regular updates and patches.